Batch requests and Claude's web search tool can be combined: a request sent through the Message Batches API may include the tool, which fetches current web content for Claude. Each search made this way carries the same price as a search in a regular Messages API request. Timing is where batches differ. The Batches API throttles web search requests for each organization in order to protect shared capacity, and a large batch containing many searches might therefore need more time to finish.